`processed_at` is one of two values that Claude Managed Agents (beta) attaches to a `user.define_outcome` event, the event that gives a session a task and a grading rubric. The other is `outcome_id`. The server assigns both, and the client sees them when the event it sent is echoed back on the session's event stream.